**Handing our Claude Enterprise MCP tunnel over to another engineer next month. What should I write down from the Kubernetes install so they can make changes?**

Record the chart version and the chart digest, and put them beside `values.yaml`. Each later change to the deployment needs both. They are the two values that you verified and filled into the chart reference when you rendered and installed it:

```text
oci://us-docker.pkg.dev/anthropic-public-registry/charts/tunnel:<chart-version>@<chart-digest>
```

Note them right after the chart is deployed, so the next engineer finds the version, the digest and your values together.